A code-review agent that gains a sharper prompt or one more tool is still a code-review agent. Turning it into a travel planner would make it something else. Claude Managed Agents treats the two cases differently: a new persona or purpose warrants a new agent from `POST /v1/agents`, whereas adjusted behavior of the same agent belongs in an update, `POST /v1/agents/{id}`. When the case is unclear, check the label, because a change that would keep the same `name` points to an update.